An administrator at a design agency, Lucía, plans to pause activity recording for her Claude organization for a while. Before she does, she wants to know exactly what stops and what carries on in the meantime.

The Claude API's Update Compliance Settings endpoint handles the pause. Sending `{"state": {"type": "disabled"}}` to `POST /v1/organizations/compliance_settings` turns off two things: the Compliance API itself and the capture of organization activity events.

One category is exempt. Access Transparency events continue to be captured while the Compliance API is disabled. When Lucía later sets `state` back to `enabled`, the Compliance API activity feed returns those Access Transparency events from the paused period.

The pause is not guaranteed to go through. If her organization has a feature that requires the Compliance API, the `disabled` request can be refused with HTTP 400 and the error code `compliance_api_in_use`.